The teacher plan outline in the English language arts reference of Anthropic's `k12-lesson-differentiation` skill defines the content and order of the plan document's `sections`. Each `##` heading becomes one section, and the body under it becomes that section's blocks. In the outline, for example, these headings each yield a section:

```markdown
## Learning Objective
## Differentiation Overview
## Tier Design
```

Claude uses `from_shared` blocks for the standard, misconceptions and exit ticket, and `labeled` blocks for the bold fields.